A course-materials portal written in Java fetches files from Claude Platform and sends them to different destinations: sometimes a zip archive being assembled, sometimes a plain file. The developer has written a loop that reads chunks into a buffer and writes them out again.

One call replaces the loop. With the Anthropic Java SDK, `client.files().download(params)` returns a binary `com.anthropic.core.http.HttpResponse`, and `response.body().transferTo(...)` transfers its content to any `OutputStream`. The download is opened in a try-with-resources block, which closes the response afterward. This version targets a file:

```java
try (HttpResponse response = client.files().download(params)) {
    response.body().transferTo(Files.newOutputStream(Paths.get(path)));
} catch (Exception e) {
    throw new RuntimeException(e);
}
```

`client` is an `AnthropicClient`, `params` identifies the file, and `path` is the target location. For the archive case, she passes the archive's own `OutputStream` to `transferTo` in place of `Files.newOutputStream(...)`.